An agent built on the Claude Messages API might ask Claude to pass a long piece of text as input to a tool, and the developer wants the input JSON to reach the client sooner. What helps here is having that JSON streamed with no buffering on the server, which lowers latency. Claude Platform provides this as a tool use feature named fine-grained tool streaming.